**Q: I have `WebFetch` in my deny rules, so Claude Code can't read or update artifacts, correct?**

Not since Claude Code 2.1.268. That release, from September 10, 2026, changed plain `WebFetch` deny and ask permission rules so that they no longer apply to reads and updates made by the Artifact tool. To block or gate those actions, write a rule for either of these:

```
Artifact
WebFetch(domain:claude.ai)
```

A deny rule blocks the reads and updates, and an ask rule gates them. If you relied on a bare `WebFetch` rule to cover artifacts, add an `Artifact` rule or the domain-scoped `WebFetch(domain:claude.ai)` rule, because the bare one no longer covers them.